Nadia, a technical writer, has turned her company's long editorial handbook into instructions for a Python agent. Her script reads the file into a variable and hands the whole text over as one very large string.

For a large custom system prompt, the Python Claude Agent SDK has a file form, `SystemPromptFile`, which she should use instead of a string:

```python
from claude_agent_sdk import ClaudeAgentOptions

options = ClaudeAgentOptions(
    system_prompt={"type": "file", "path": "handbook-prompt.md"},
)
```

Reading the file herself doesn't help, because the result is still a string. The Python SDK passes a string prompt as one command-line argument to the CLI subprocess, and a prompt beyond the operating system's argument-length limit fails at process spawn, before any API request is sent. On Linux the error is `Argument list too long`.